Honest provenance is the aim when a social studies excerpt is a paraphrase or composite of period language and not a verbatim quote. A citation as exact as "p. 254" is reserved for words quoted verbatim from that page, so an adapted excerpt cites only the collection, and no quotation may be credited to a document other than its real one. To flag the adaptation, Anthropic's `k12-lesson-plan-creation` skill (repository anthropics/k12-teacher-skills) tells Claude to give the source card's `origin` field the value `"adapted from <publication>, <year>"`.